**Incident write-up: a missing field in the shipment importer**

*What happened.* A Python job asked Claude, through the Claude API, to pull shipment details out of carrier emails as JSON. The format was described only in the prompt. One answer lacked the `tracking_number` field, and the step that loads records into the warehouse system failed on it.

*Why we changed approach.* Rewording the prompt was our first idea. Structured outputs, however, are meant for this case: they make Claude's responses follow a schema so that code can parse them. They suit data extraction from text or images, sorting into categories, structured reports and formatted API responses, and they are the answer when invalid JSON, missing fields, inconsistent types or other schema violations persist despite careful prompting.

*Which feature.* We chose JSON outputs (`output_config.format`), which set the format of Claude's response. Strict tool use (`strict: true`) guarantees schema validation on tool names and inputs, and is the choice when invalid tool inputs break an application. The importer calls no tools.

*The fix,* in the Python SDK with `claude-opus-5-6`:

```python
from pydantic import BaseModel
# ...

class Shipment(BaseModel):
    carrier: str
    tracking_number: str
    delayed: bool

client = Anthropic()

response = client.messages.parse(
    model="claude-opus-5-6",
    max_tokens=1024,
    messages=[{"role": "user", "content": "Extract the shipment: Northline parcel NL4471 is running a day late."}],
    output_format=Shipment,
)
print(response.parsed_output)
```

`client.messages.parse()` is the recommended Python method. Given the Pydantic model, the SDK transforms its schema, sends it as `output_config.format`, validates what comes back and exposes the parsed `Shipment` as `response.parsed_output`.

*Scope note.* The response schema governs only Claude's direct output. If the importer later gains tools or thinking, then tool calls, tool results and thinking fall outside it. In rare cases a response still might not match the schema.